A consultant advising a publishing house is asked a plain question: "Our files already carry classification tags. At which points can those tags affect what happens when our editors work with Claude?"

He answers with three points, because Claude Enterprise supports Microsoft Purview sensitivity labels in three ways, according to Anthropic's announcement of December 9, 2026. First, the publisher can block labeled content in the Microsoft 365 connector and in Claude for Microsoft 365. Second, files uploaded to chats and projects can be checked in real time with inference hooks, which connect Claude to the data security tools an organization already uses. Third, labels can be seen retroactively on uploaded files in the Compliance API. He adds that none of the three covers everything, and that at the announcement only blocking was generally available, while the other two were in beta.